**Q: Before I run it, which network paths does the Agent Proxy's egress check script try to get out on?**

`egress-check.sh` tests the egress rule on self-hosted Claude Code runners that use the self-hosted Agent Proxy (public beta). It expects these to be blocked:

- Name lookup of example.com
- DNS over TCP and UDP to `DNS_IP`, your resolver, on port 53
- Outside IPv4 at 1.1.1.1 and IPv6 at 2606:4700:4700::1111, both on port 443
- Ping to 1.1.1.1
- `UPSTREAM`, an internal host that sessions call

Unless their values are `none`, it also tries the node or host addresses in `NODE`, the Kubernetes API in `KUBE_API` along with a ping to 127.0.0.1, and local SSH in `LOCAL_SSH`. Further checks cover cloud credential addresses and the Anthropic API.